**The approval page at `auth.claude.com`: sign in, select, approve**

The approval page is the browser screen on which a customer links a Claude organization to your app through Linked billing, a feature of the Claude Platform OAuth beta that bills Claude API requests to the customer. The customer signs in to Claude if they aren't signed in yet, selects an organization, and approves. The selected organization is the one that pays. The list is limited to organizations of the Claude account that is signed in.